Before building a session in which one Claude agent hands work to others, check the model ID. These twenty IDs qualify: `claude-haiku-4-5-20251001`, `claude-haiku-5-5`, `claude-sonnet-4-6`, `claude-sonnet-5`, `claude-sonnet-5-5`, `claude-sonnet-5-6`, `claude-opus-4-5-20251101`, `claude-opus-4-6`, `claude-opus-4-7`, `claude-opus-4-8`, `claude-opus-5`, `claude-opus-5-5`, `claude-opus-5-6`, `claude-mythos-preview`, `claude-mythos-5`, `claude-mythos-5-1`, `claude-mythos-5-2`, `claude-fable-5`, `claude-fable-5-1` and `claude-fable-5-2`. Together they make up the models supported by multiagent orchestration, a beta feature of Claude Managed Agents.